A concrete revision prompt, as recommended in Claude Academy's "AI Fluency for K-12 Educators" course, tells the AI tool exactly what to change in a draft. The course contrasts it with "make it better" and gives this example: "shorten the steps in the center directions and add a picture cue for each one." After submitting such a prompt, the teacher compares the revision to the original.